Going from an earnings call and filings to an updated model and a draft note is the workflow covered by one of the two equity-research templates in Anthropic's `anthropics/financial-services` repository. A ticker and a period are the inputs, sent to the Claude Managed Agent as the steering event `Process earnings: <ticker> <period>`. The work is divided among three subagents known as leaf workers. Neither transcript-reader nor model-updater has `Write`, which is reserved for note-writer. This template's name is `earnings-reviewer`.